Halfway through a long refactor in the Code tab, Lindiwe decided the approach was wrong and quit Claude Desktop, assuming that would end it. When the app next launched, the session carried on editing, although she had not opened it.

Her company runs a third-party (3P) deployment, and Claude Desktop v19.39161.1 (2026-12-17) changed how such deployments treat Code sessions that a quit or an update interrupted. They began to continue at the next launch without anyone opening them, as tasks do too. The release notes warned that work can therefore run on the organization's model provider with nobody at the computer.

Quitting no longer serves as a way to abandon a job. To keep a session from resuming, Lindiwe presses Stop before she quits Claude Desktop, and her administrator can pass the same advice to the rest of the team.